**`allowed_non_write_users`**

`allowed_non_write_users` is an input of the Claude Code GitHub Action that lets specific users trigger Claude even though they lack write access to the repository. It doesn't work alone: you also have to pass your own `github_token` input. The input creates an exception to the write access check, which otherwise requires the triggering user on issue and pull request events to have write access and fails the run if they don't. Events with no user author, such as a `schedule` trigger, skip that check entirely.